Lessons at a sailing school pair a short explanation with a drawing of each knot. While packaging the lessons so that Claude can answer students and credit the lesson it used, the developer wonders where the drawings go.

They can't go inside the `search_result` block, which is the Claude Platform content block for citable retrieved content. Search results hold text only; images and other media are not supported in the `content` array. Every item there must be a text block whose `type` is `"text"` and whose `text` is a non-empty string. A lesson that consists of a drawing alone therefore needs some written description before it can be sent, since an empty string doesn't qualify.

```json
{
  "type": "search_result",
  "source": "https://lessons.example.com/bowline",
  "title": "Tying a Bowline",
  "content": [
    { "type": "text", "text": "Form a small loop, then pass the end up through it." }
  ],
  "citations": { "enabled": true }
}
```